Adding a gift card, changing a price or setting up a build-your-own bundle all alter what a Subbly store sells. So does creating or editing one-time products, subscription products, variants, plans and fixed bundles, with bundles including subscription boxes and kits. In Subbly Ecommerce Toolkit, the Claude marketplace plugin linking an AI assistant to the Subbly ecommerce platform, these tasks fall to the component named `subbly-catalog`.